**Runbook: retiring a finished project's workspace on Claude Platform**

A workspace groups one project's API keys, members and resources inside an organization. When a project ends, these steps shut its workspace down through the Admin API with the Anthropic Python SDK.

**1. Pick a credential.** The project's own key will not do, because keys scoped to a single workspace, workspace keys included, don't work on these endpoints. Use a Console Admin API key, an access token with the `org:admin` scope, or a personal or service account key scoped to the organization. That last kind can do only what its user or service account is permitted to do.

**2. Confirm the ID.** Read it from the **ID** column at `platform.claude.com/settings/workspaces`, or print the active workspaces:

```python
import anthropic

client = anthropic.Anthropic()

for ws in client.organization.workspaces.list(limit=10, include_archived=False):
    print(f"{ws.id}: {ws.name}")
```

The loop does not stop after ten entries. The SDK requests further pages by itself, and `limit` only sizes each page. The default workspace is missing from this output unless the List Workspaces call passes `include_default=true`, although the Console page shows it.

**3. If only one person is leaving, stop here and remove that member.** The user ID comes first, and the workspace is a keyword argument:

```python
client.organization.workspaces.members.remove(
    "user_01WxYzAbCdEfGhJkMnPqRsTu",
    workspace_id="wrkspc_01JwQvzr7rXLA5AGx3HKfFUJ",
)
```

**4. Otherwise, archive the workspace.**

```python
ws = client.organization.workspaces.archive("wrkspc_01JwQvzr7rXLA5AGx3HKfFUJ")
print(ws.id, ws.archived_at)
```

There is no way back from this call. Every Developer API key created for the workspace is archived within seconds, and keys scoped to the organization can no longer act there, so move any live traffic beforehand. Historical data is kept for reporting. The default workspace cannot be archived.